An engineer at a consumer-goods company is sketching a system where staff ask business questions in plain language, and he isn't sure whether one model should do everything or whether the work should be split. L'Oréal's multi-agent analytics system, described in Anthropic's enterprise AI transformation guide for retail, splits it. Claude is the main orchestrator, the model that coordinates the others, of 15+ specialized agents that together turn user questions into insights and visualizations. When an employee asks a question in natural language, Claude coordinates with semantic API agents, data retrieval systems, and specialized agents for calculations, product master data and geography master data. The guide calls this design multi-agent orchestration with Claude at the core.